`cwd` is a field in the input JSON that Claude Code passes to a hook, and its value follows Claude around. Once Claude enters a worktree, `cwd` is the worktree root. Once Claude runs `cd`, it is the new directory. Read this field whenever a hook needs to know which directory Claude is working in. Command hooks receive the input JSON on stdin, and HTTP hooks receive it as the POST request body.